Two skills, one for writing and one for analysis, come with a Claude marketplace plugin built around X (Twitter). Scraping and analyzing X content for insights is handled by x-insights, while generating X content from community insights and trends falls to x-content-generator. The plugin that bundles this pair is X Content Intelligence.